**My manager wants a proposal to move our Claude API workload to a cheaper model by Friday. Anything I should test beforehand?**

Test effort first, provided your current model exposes it. In Claude API cost optimization, effort comes ahead of model choice among the tradeoffs. The setting, `output_config.effort`, scales thinking and tool-call depth while leaving the model unchanged, so you can measure how much capability the workload needs without swapping anything else.

Run your project's eval at each level that the model accepts with your `thinking` setting, and compare pass rate and cost per completed task. Take up the model switch once those numbers are in. If the model has no effort parameter, there is nothing to sweep.